Eight tools appear in one Claude marketplace listing for retail advertising. Two carry Amazon names, `amazon_ads_read` and `amazon_ads_write`, and two carry Walmart names, `walmart_ads_read` and `walmart_ads_write`. Three more begin with "get": `get_connections_status`, `get_tool_schema` and `get_usage_status`. The eighth is `activate_ad_accounts`. Together they form the tool set of Adspirer Retail Media Ads, the plugin that acts as a retail media agent for Amazon Ads and Walmart Connect.